**I have a Compliance Access Key with only `read:compliance_org_settings`, which I hear is retired. Can I just edit the key and tick the replacement permission?**

No. The scopes on a Compliance Access Key are fixed at creation, so an existing key can't gain a new one. Moving your Compliance API integration off the retired scope takes three steps, in this order:

1. Create a new Compliance Access Key with `read:compliance_org_data` selected.
2. Update your integration so that it sends the new key.
3. Delete the old key.

Until you switch, the old key keeps getting a 403 `permission_error` from `GET /v1/compliance/organizations/{organization_id}/settings`. Retrying won't help, because the retired scope authorizes no request.